**Create Workspace with a bucket already attached**

The Admin API's Create Workspace request accepts the same `inference_data_privacy` settings that attach a customer-owned Google Cloud Storage bucket to an existing workspace. The name is `inferenceDataPrivacy` in the Java and PHP SDKs and `InferenceDataPrivacy` in the C# and Go SDKs. The new workspace starts with the bucket attached and uses Enterprise Frontier Safeguards (beta), even if the organization has Legacy Zero Data Retention. A response of `workspace_created_incomplete` means that the workspace exists, so don't send the request again.